Half the per-token price of Claude Opus 5.6 buys access to the other model that Anthropic launched on December 21, 2026. Input was priced at $2 USD per million tokens (MTok) and output at $10 USD per MTok, against $4 and $20 for Claude Opus 5.6. Anthropic built the lower-priced model for coding, agent, and enterprise workloads that are well scoped. Its name is Claude Sonnet 5.6, and its model ID is `claude-sonnet-5-6`.